A changelog line saying "not enabled by default" records what was intended for the configuration; it does not show whether the code can be reached. For that reason Claude is directed to set changelogs and documentation aside and read the code that sets the defaults to see what is really enabled. The instruction is part of establishing the baseline in Default Attack Surface Reduction, a stage of the Claude Security plugin's attack-surface-analysis skill.